claude.ai, the Playground in the Claude Console, and the Claude API are the three access points for vision, Claude's stable capability for taking images as input. Each accepts pictures in its own way. On claude.ai, a user uploads an image like a file or drags and drops it directly into the chat window. The Playground lets images be added to any **User** message block. An API request carries the picture as an `image` content block.